**Can I just add `password:` next to `username:` in the YAML for self-hosted Claude Managed Agents email?**

No. The password is an environment-only setting, which you provide as `CMA_MAIL__PASSWORD` in the server's environment. The `mail` block in the settings file holds the rest: `host` for the SMTP server, `from` for the sender, a `recipients` list, and `username`.

```yaml
mail:
  host: smtp.example.com
  from: cma-server@example.com
  recipients:
    - alerts@example.com
  username: mailer
```

The username and password go together: set both or neither, because with only one the server can't send email. For an SMTP server that needs no sign-in, remove the `username` line and set no password. Restart the server after changing these settings.